**Quick way to see which versions my scvi-tools environment is running?**

Import the four packages and print each one's `__version__` attribute. This snippet comes from the scvi-tools troubleshooting guide in Anthropic's bio-research plugin, and it covers scvi-tools itself along with scanpy, anndata and torch:

```python
import scvi
import scanpy as sc
import anndata
import torch

print(f"scvi-tools: {scvi.__version__}")
print(f"scanpy: {sc.__version__}")
print(f"anndata: {anndata.__version__}")
print(f"torch: {torch.__version__}")
```

Note two naming details. The scvi-tools package is imported under the name `scvi`, so its version is `scvi.__version__`. Scanpy is imported with the alias `sc`, which makes its version `sc.__version__`. The other two, `anndata.__version__` and `torch.__version__`, use the package names unchanged.